# Worked example: a voice concierge on the Claude API that pauses too long

A hotel runs a phone concierge on the Claude API. Guests hear silence after each question, and calls are rare overnight. The team works through the complaint in four steps.

**1. The silence.** The levers for silence before the first output are streaming, the thinking display, a status line or a spoken holding phrase, and no thinking up front. On a phone line, the team picks streaming and a holding phrase such as "Let me check." They note that these change how long the wait feels more than how long it is. They leave display settings alone, since a display setting can delay the first text.

**2. The thinking.** Usage data shows that thinking makes up most of the output. Lower effort is the first lever. Breakfast-hours questions and itinerary changes differ in difficulty, so effort is set per message. Turning thinking off is the steepest trade and stays in reserve. Both options trade capability directly, so the team checks the typical wait and the slow tail.

**3. The long answers.** Some replies run on. An output shape and no commentary between tool calls come before anything paid; structured outputs belong to the same group. The risk is that a shape cuts content the guest needs, and in an agent shorter replies change what happens next. If more speed is required, fast mode costs more, and the other route is a different model.

**4. The first call at night.** After a quiet spell the prompt cache is cold. Pre-warming, a longer cache duration and keep-alives fit this pattern, and each is billed. They would gain nothing during steady daytime traffic, or if the cached prefix were short.

Each change is timed against the current setup and run through the eval.